**Changing Zoom video channels and their contents**

Changing a Zoom video channel can mean creating, updating or deleting the channel itself, running channel actions, creating, updating or deleting its permissions, or adding and deleting the videos and playlists it holds. The classic OAuth scopes reference in the Zoom plugin, part of `anthropics/knowledge-work-plugins`, assigns all eleven of these APIs to a write permission in the Zoom Video Management category. That permission is `video_mgmt_channels:write`, and `video_mgmt_channels:write:admin` carries the same list.